Latency reduction on the Claude API, which means shortening the time Claude takes to process a prompt and respond, rests on three main techniques. The first is choosing the right model, such as Claude Haiku 5.5 for speed-critical applications. The second is minimizing tokens in the prompt and in the expected output. The third is streaming, which sends the response back before it is complete and improves perceived responsiveness.